Michael Moore's article "Seven security projects for defenders to start now," published by Anthropic in December 2026, states that none of its seven projects are new ideas. What has changed, according to Moore, is how much time defenders have when something goes wrong. He acknowledges that the projects take time and budget and that many need buy-in from teams beyond security, but he writes that in Anthropic's experience AI can now take on much of the work that used to stall projects like these.